Claude Cowork has built-in confirmation prompts that ask for the user's approval before certain actions. Claude always asks before it deletes a file. In the default permission mode, it also asks before it sends or shares something. These prompts are a minimum level of protection. Cowork is an autonomous tool that can reach files, apps and connectors, so the user is expected to take precautions of their own in advance, which keeps Claude from doing something the user didn't intend.